Several third-party platforms attach conditions to Claude's image input, such as base64-only sources on Claude Models on Google Cloud (Google managed) or a 5 MB encoded-image cap in the Messages API on Amazon Bedrock. One platform lists vision through the Messages API alone, for every Claude model, and adds no note about source type or size. That platform is Microsoft Foundry, where a developer sending images to Claude uses Messages API requests.